In a Ruby app that drafts newsletters for community gardens, one method assembles the whole request for Claude and another sends it. The developer passes a home-made hash between them and would prefer a typed object describing the entire call.

The Anthropic Ruby SDK provides a Params class for that purpose. `Anthropic::MessageCreateParams` holds the arguments of a message creation request, and the finished object can be splatted, meaning expanded into keyword arguments with Ruby's `**` operator, into `anthropic.messages.create`.

```ruby
anthropic = Anthropic::Client.new

params = Anthropic::MessageCreateParams.new(
  max_tokens: 1024,
  messages: [Anthropic::MessageParam.new(role: "user", content: "Hello, Claude")],
  model: Anthropic::Model::CLAUDE_OPUS_5_6
)
anthropic.messages.create(**params)
```

This is equivalent to writing the three keywords directly in the call. Her building method can now return `params`, and the sending method needs only the final line.